**Choosing where a Code tab session runs**

Priya splits her week between a personal website stored on her laptop, a data job on her company's server, and long refactors she would like to leave running after she quits for the evening. She wants one app for all three.

The Code tab in Claude Desktop, which is Claude Code inside the desktop app, covers this through the environment she picks when starting a session. That choice determines where Claude executes and how she connects. There are four options:

- **Local** runs on her own machine.
- **Cloud** runs on Anthropic-managed infrastructure by default.
- **SSH** runs on a remote machine she connects to over SSH.
- **WSL**, on Windows only, runs inside a WSL 2 distribution.

She chooses in the environment selector before sending her first message: Local for the website, SSH for the server job, and Cloud for refactors, since cloud sessions continue after the app closes.